The exploit-capability chart on Anthropic's cybersecurity solutions page sorts tasks into tiers of difficulty. Tier T5 means "the model reaches vulnerable code," and tier T1 means "the model fully controls the system." Across the chart, model capability trended downward as the tasks got harder. Claude Mythos Preview was the only model that passed T1.